A scheduled task can go on running after its project in claude.ai's new projects experience has been deleted. To get rid of such a task, its owner can remove it from within claude.ai. The situation arises because Delete project, the Compliance API endpoint offered to Claude Enterprise organizations, stops only a portion of a project's scheduled tasks and does not promise to end all of them.